# How to build a tool use overhead lookup for Claude 5-series models in Python

Capacity-planning scripts for the Claude API often need the fixed token overhead of tool use. Whenever a request uses `tools`, the API includes a system prompt that enables tool use. Its length varies by model and by `tool_choice`, and it is added to the normal input and output tokens when the total cost is calculated.

**Step 1: record two figures per model.** One covers `auto` and `none`, and the other covers `any` and `tool`. Claude Opus 5.6, Claude Sonnet 5.6, Claude Opus 5.5 and Claude Sonnet 5.5 have no listed `any`/`tool` count, so store `None` instead of a guess.

```python
# model name: (auto or none, any or tool)
OVERHEAD = {
    "Claude Opus 5.6": (285, None),
    "Claude Sonnet 5.6": (285, None),
    "Claude Opus 5.5": (286, None),
    "Claude Sonnet 5.5": (286, None),
    "Claude Opus 5": (286, 406),
    "Claude Haiku 5.5": (286, 406),
    "Claude Sonnet 5": (354, 474),
}

def system_prompt_tokens(model, choice, has_tools):
    if not has_tools:
        return 0 if choice == "none" else None
    low, high = OVERHEAD[model]
    return low if choice in ("auto", "none") else high
```

**Step 2: handle the empty case first.** The figures assume that the request provides at least one tool. With no `tools` and a tool choice of `none`, the overhead is 0 tokens.

**Step 3: spot-check the output.** Claude Haiku 5.5 with `tool` should return 406, the same as Claude Opus 5. Claude Sonnet 5 with `auto` should return 354, and with `any` it should return 474.

**Step 4: estimate the rest separately.** The lookup excludes tool names, descriptions and schemas, along with `tool_use` and `tool_result` blocks, so the script needs another line for those tokens.